# Design note: what a `cma-sandboxes` Helm release owns

Several operations on Claude Managed Agents self-hosted sandboxes on Kubernetes depend on where the Helm release ends.

**Inside the release** are the dispatcher, the network policies that confine sandboxes, and two objects kept outside the namespace. The first is a cluster-wide binding that lets the dispatcher ask the cluster who a sandbox's token belongs to. The second, on `eks`, is the RuntimeClass when this release created it. `helm uninstall` takes all of these, so the release that created the RuntimeClass is removed after every other release.

**Outside the release** are the sandboxes the dispatcher made for sessions, along with their volumes. This split makes a lone `helm uninstall` dangerous. The policies disappear while those sandboxes keep running, now able to reach the metadata server, the cluster's API endpoint and the private ranges.

**Recovery on GKE** works around Helm's record of the release. If GKE dropped the `v1alpha1` Agent Sandbox API before the release moved to `v1beta1`, `kubectl api-versions` shows only `v1beta1` and `helm upgrade` fails with `no matches for kind "SandboxTemplate"`. The remedy, valid only once `v1alpha1` is no longer listed, deletes the SandboxTemplate, the SandboxWarmPool and Helm's release history, then installs over the remaining objects. No sandbox, volume or network policy is deleted. Because this install removes no policy that changed settings would drop, the settings file loses `gke.sandboxAPIVersion` and keeps all other `egress` and `gke` values as the release had them.

**Owner references** are a separate job. After the reinstall, objects owned by existing sandboxes still need their owner reference patched from `agents.x-k8s.io/v1alpha1` to `agents.x-k8s.io/v1beta1`. A volume whose sandbox was deleted before that patch remains until someone deletes it, and setting `kubectl -n cma get pvc` beside `kubectl -n cma get sandboxes` reveals it.